When does a hand-written browser agent stop sending requests to Claude? In Anthropic's example for the beta browser toolset (Python and TypeScript SDKs), it stops as soon as a response contains no `tool_use` block for the driver's toolset. In TypeScript, `calls` is the array of those blocks:

```typescript
if (calls.length === 0) {
  break;
}
```

If Claude keeps making browser calls in every response, the loop ends after ten requests. That limit is the example's constant `MAX_TURNS = 10`.